US §504 statutory damages, like other statutory remedies, depend on local law, even though copyright itself is Berne-multilateral; enforcing a copyright remains a jurisdiction-specific matter. Trademarks are territorial, so registering a mark in the US does not carry that right into other countries. These points about how far rights and remedies reach are stated in the `cease-desist` skill, which drafts and triages cease-and-desist letters in the IP Counsel plugin `ip-legal` of `anthropics/claude-for-legal`.